Slip-rental forms at a marina have fixed rules: boat length filled in, dates in order, a berth selected. The booking tool's prompt says "write code to check the form," which means the checker gets generated again on every run.

For deterministic operations like this, an Agent Skill (a `SKILL.md` instruction file bundled with scripts and references) should ship a ready-made script. The developer writes `validate_form.py` once. Pre-made scripts are more reliable than generated code, save tokens and time, and stay consistent across uses.

Each mention of a script should also state whether Claude executes it or reads it:

```markdown
Run `analyze_form.py` to extract fields
See `analyze_form.py` for the extraction algorithm
```

The first line means execute, and the second means read as reference. Execution is the preferred choice for most utility scripts, while reading suits complex logic.